**Q: I've set up plenty of MCP servers and like to see what an agent can call before I add one. Which tools come with Informatica Data Exploration?**

The Informatica Data Exploration MCP server, listed in the Claude marketplace, provides four tools:

- `data_explore`
- `get_skill_execution_updates`
- `master_data_explore`
- `request_upload_url`

These are the calls an AI agent can make once the plugin is added. The server as a whole wraps Informatica's CLAIRE data-exploration agent and exposes its skills for exploring dataset content and mastered entities in IDMC, which includes column-level insights and MDM (master data management) golden-record queries.